A first-year analyst at a boutique advisory firm drafts a company profile for a pitchbook and fills the peer table with valuation ratios only. Her associate sends it back and asks how fast those companies grow and how profitable they are.

The tear-sheet skill in S&P Global's partner-built plugin, in the GitHub repository anthropics/financial-services, anticipates that objection. Its Investment Banking / M&A reference says the Trading Comps table, which sets the company beside comparable companies, should show multiples together with operating metrics, because "bankers use these together, not multiples in isolation."

The table has four rows: EV/Revenue (NTM), EV/EBITDA (NTM), Revenue Growth % and EBITDA Margin %. EV is enterprise value, and NTM (next twelve months) marks a forward multiple. The company takes the first data column, each comp gets its own column, and a Peer Median column closes the table.